Organization settings in Claude Enterprise hold two of the levers that affect spend: the default model and the effort caps, which limit the effort level a role can use. The analytics dashboard serves a different purpose. It shows adoption and spend trends, including spend by model and top consumers, and the regular spend review runs off it.